An expired file in the Claude Files API can no longer be used in a message: any Claude API message that references it fails. In the Anthropic Java SDK, the expiry is set at upload with `expiresInSeconds` on `FileUploadParams` and can't be changed later, so the value has to cover the whole period in which messages will use the file. The reference in question is a block such as `DocumentBlockParam.builder().fileSource(meta.id()).build()`, where `meta` is the upload's `FileMetadata`. Expiry makes messages fail, but it is not a guaranteed-deletion control.